# Worked Example: Tracing Quantium's Claude Adoption Through Coding

Software development is one of the kinds of work done at Quantium, a data analytics and AI consulting company. Following it through Anthropic's case study shows how platform choice, rollout, results and client work connect.

**Platform.** Quantium chose Claude Enterprise as its enterprise AI platform. Two of the strengths the case study lists bear directly on engineering: advanced reasoning for technical challenges, and versatility across business and technical work. The other three were performance on complex analytical problems, data privacy protections, and commitment to responsible AI development.

**Rollout.** Quantium's implementation strategy had four parts. A clear vision set the standard "every person, every day, powered by AI," with leaders showing useful applications. Practical guardrails were designed to enable AI use rather than restrict it. A capability program mixed hands-on practice with educational programs and tutorials. Each business unit was also encouraged to develop AI applications for its core workflows.

**Result.** The case study reports that AI was writing the majority of the code for Quantium's top-performing technical teams, and that tasks which once took days were finished in hours. The company's target went further: AI-driven development for the vast majority of all its coding work.

**Client work.** Adam Driussi, Quantium's Co-founder and CEO, said the company was carrying the practical insights from its experience with Claude to enterprise clients around the world. His stated purpose was to help them get past AI experimentation to genuine competitive advantage.